**I expected a `DownloadFile`-style permission on Claude Platform on AWS so I could withhold it from read-only users. Where is it?**

Downloading is part of `GetFile`. That IAM action authorizes the metadata route `GET /v1/files/{id}` and the content route `GET /v1/files/{id}/content` together, so a principal with read-only access can retrieve the bytes of a file rather than merely seeing that it exists.

The complete set of Files actions, all under `aws-external-anthropic`, is:

| Action | Routes |
| --- | --- |
| `CreateFile` | `POST /v1/files` |
| `GetFile` | `GET /v1/files/{id}`, `GET /v1/files/{id}/content` |
| `ListFiles` | `GET /v1/files` |
| `DeleteFile` | `DELETE /v1/files/{id}` |